# The Safety Cases API and where it fits

A Safety Case is something Anthropic sends to an organization for review, and it comes with a clock: the receiving team has 7 calendar days to notice it, investigate, and respond. The Safety Cases API lets the organization's own software take part in that work over HTTP. A tool can find each new case, read the messages that were flagged, and submit the team's response.

The API is in beta and is one part of the Compliance API. It also falls under Enterprise Frontier Safeguards, which is itself in beta and is offered under the organization's agreement with Anthropic, such as the Internal use only terms, the Commercial Terms of Service, and the Service Specific Terms.

Three platforms carry the beta:

- the Claude API
- Claude Platform on AWS
- Claude Models on Google Cloud (Anthropic managed)

Credentials differ among the three, but several habits are shared. Access always begins with turning on the Compliance API if it is off. Every request carries the `anthropic-version` header. And the way to check access is the same everywhere: list the Safety Cases at `/v1/compliance/review/cases`. A 200 response shows that the caller can list them, and an empty list counts as success. On Claude Platform, the test is run with the environment variable `ANTHROPIC_ADMIN_KEY` set to the Console Admin API key being checked.